**Beta-Namespace Types in the Go Tool Runner**

One naming pattern runs through the tool runner of the Anthropic Go SDK. The runner is a beta feature that carries out Claude's tool use loop automatically. It is reached through `client.Beta.Messages`, and the values that pass in and out of it use types whose names contain `Beta`. The pattern shows at four points in a run.

*Going in.* The conversation is a `[]anthropic.BetaMessageParam`, and a user turn is built with `anthropic.NewBetaUserMessage` around `anthropic.NewBetaTextBlock`.

*Configuration.* `NewToolRunner` takes a `[]anthropic.BetaTool` and an `anthropic.BetaToolRunnerParams`. The request fields (`Model`, `MaxTokens`, `Messages`) are nested in `BetaMessageNewParams`, whereas `MaxIterations` is a field of the outer struct. Below, `client` is an existing SDK client and `weatherTool` is an existing runner tool.

```go
runner := client.Beta.Messages.NewToolRunner(
    []anthropic.BetaTool{weatherTool},
    anthropic.BetaToolRunnerParams{
        BetaMessageNewParams: anthropic.BetaMessageNewParams{
            Model:     "claude-opus-5-6",
            MaxTokens: 16000,
            Messages: []anthropic.BetaMessageParam{
                anthropic.NewBetaUserMessage(anthropic.NewBetaTextBlock("Is it sunny in Lisbon?")),
            },
        },
        MaxIterations: 5,
    },
)
```

*During the run.* A tool's handler function returns `(anthropic.BetaToolResultBlockParamContentUnion, error)`. A text result has this form:

```go
return anthropic.BetaToolResultBlockParamContentUnion{
    OfText: &anthropic.BetaTextBlockParam{Text: "Sunny, 72°F"},
}, nil
```

*Coming out.* `RunToCompletion` continues the loop until Claude produces a final response. It yields a `*BetaMessage`, and that message's `Content` is a `[]BetaContentBlockUnion`. Each union value is narrowed with `AsAny()` in a type switch, where the case for text is `anthropic.BetaTextBlock` and not `TextBlock`.

```go
message, err := runner.RunToCompletion(context.Background())
if err != nil {
    log.Fatal(err)
}
for _, block := range message.Content {
    switch block := block.AsAny().(type) {
    case anthropic.BetaTextBlock:
        fmt.Println(block.Text)
    }
}
```